Elena attached to a running Claude Code background session, typed `/model opus` to get it past a difficult step, and later found that her new sessions were starting on that model too.

Running `/model` while attached, meaning inside the session's full conversation, does switch that session's model. It also has a wider effect: a typed `/model <name>`, or a selection from the picker, is saved as the default for new sessions.

To change one session only, she should open the picker with `/model` and press `s`, which makes the switch session-only. That switch holds even if the session is respawned.

This differs from typing `/model` in the dispatch input of agent view (`claude agents`, research preview), where the choice stays with that window and isn't saved to a settings file.